**First time using the Admin API. What does the Python SDK call to add an organization webhook endpoint look like, and what comes back?**

Call `client.beta.organization.webhooks.create` with the URL that should receive events and the event types you want. This example subscribes to the two encryption key events:

```python
import anthropic

client = anthropic.Anthropic()

endpoint = client.beta.organization.webhooks.create(
    url="https://example.com/anthropic-webhooks",
    name="Key alerts",
    enabled_events=[
        "external_key.failed",
        "external_key.recovered",
    ],
)

print(endpoint.id)
```

The response holds the new endpoint's fields, such as `endpoint.id`, along with its `signing_secret`, which you use to verify deliveries. Store the secret securely, because only create and replace-secret responses include it. `name` is optional, while `enabled_events` needs at least one entry. Organization webhooks are in beta on the Claude API, and the SDK sends the `anthropic-beta: webhooks-2026-10-07` header for you.